**When `SSL_CERT_FILE` in Claude Code settings has no effect**

A variable such as `SSL_CERT_FILE` placed in Claude Code settings can be ignored in certain sessions, along with other CA-bundle, tool-proxy, git TLS and git config variables. Under Claude Desktop the effect is narrower and touches project settings alone. The behavior dates from October 14, 2026, when Claude Code 2.1.300 introduced it, and the sessions it applies to are `CLAUDE_CODE_PROVIDER_MANAGED_BY_HOST` sessions.